To switch accounts per project, a developer of a hiking-trail guide app has each project folder export `ANTHROPIC_PROFILE`. His global shell config also exports `ANTHROPIC_API_KEY` and `ANTHROPIC_BASE_URL`, and the Anthropic CLI, `ant`, keeps using that key and host in every folder.

The environment variable is the weaker way to name a profile. With `ANTHROPIC_PROFILE` set, `ANTHROPIC_API_KEY`, `ANTHROPIC_AUTH_TOKEN` and `ANTHROPIC_BASE_URL` still win. Only the `--profile <name>` flag makes a request ignore those three, and only from `ant` 2.17.0.

He can upgrade to 2.17.0 or later and pass `--profile <name>` on each command, or remove the global exports and keep his per-folder variable. With the flag, the request fails if the profile doesn't exist or isn't logged in, unless `--api-key-stdin` or `--auth-token-stdin` passes a credential. `ant beta:worker` ignores `--profile`, so for that command the variables have to be cleared.